The model menu in the Claude app sits next to the send button and holds three settings. The first is the Claude model you are chatting with, the second is the amount of effort Claude puts into each response, and the third is whether Claude uses thinking, meaning it works through its reasoning before it answers. None of these is locked when a chat begins. You can change the model, the effort level or the thinking setting at any point in a conversation, and the new choice takes effect with Claude's next response.